**How Claude Mythos Preview found Comcast's authentication vulnerability**

Claude Mythos Preview identified a critical authentication vulnerability at Comcast by maintaining context across code, configuration and application behavior instead of evaluating files or components in isolation. Anthropic's October 6, 2026 article explains why that mattered: no single defective component caused the flaw. It arose from the interaction of multiple systems and assumptions, each of which appeared correct when reviewed independently.